**Evaluating script inside a page with the Claude beta browser toolset**

Reading from the DOM, `window` or a page's variables is possible in the Claude beta Messages API's browser toolset by running JavaScript in the page context. What comes back is the value of the final expression, so the script ends with that expression, and the reference warns: "do NOT use `return`". The script is passed as the `text` string of the `javascript_exec` action.

Example input, ending in an expression:

```json
{ "text": "const n = 4; n * 2" }
```